**Q: DM or my own channel? Need a rule of thumb for working alone with Claude in Slack.**

With Claude Tag, choose a one-to-one DM in two cases: the task is personal and runs on your own connections, or the data shouldn't run through a shared channel connection. A DM uses your own claude.ai connectors, while a channel uses the connections an admin set for it.

Choose your own channel, meaning a Slack channel with only you and Claude in it, for standing work such as a recurring digest. It is also the right place for anything you might later hand off or show someone, because a thread there is ready to pass to a teammate when scratch work turns into a team task.